The contact-actions skill in the Common Room plugin (Anthropic's knowledge-work-plugins repository) gives Claude this rule about failed runs: "Never retry automatically: a repeat starts a new run and can enroll contacts twice." A run is one action, such as a sequence enrollment, applied to an audience of contacts. In place of an automatic retry, the skill has Claude offer to rerun only the failed contacts, and only once the cause is fixed and the seller agrees.